`at capacity` in the new tunnel client's logs means you remove that second client instead of the old one, during a connect token replacement on a Docker Compose install of a Claude Enterprise MCP tunnel. With `OLD` and `NEW` holding the two container IDs, this command removes the old client only if the new one has authenticated:

```bash
sleep 5; docker logs "${NEW:?}" 2>&1 | grep "at capacity" ||
  { docker logs "$NEW" 2>&1 | grep "relay authenticated" && docker stop "$OLD" && docker rm "$OLD"; }
```

On `relay authenticated`, continue. On empty output, rerun it. A second empty result is handled like `at capacity`.